**`SessionStore`: which transcript copy survives a run**

A `SessionStore` in the Claude Agent SDK (TypeScript and Python) mirrors session transcripts to external storage, and how a run started decides which copies remain afterward. For a fresh session, the local transcript under your config directory outlives the run and the store receives a copy. The same holds for a resume when the store has nothing for that session. For a run resumed from the store, the local copy is deleted at run end, which leaves the store with the only durable copy.